After a rebrand, a hotel group asks its guest-messaging vendor for a clean account, and the vendor's developer plans to issue a new customer identifier for the group's Claude API requests. Two weeks earlier, a support fix had already swapped that identifier once.

The identifier belongs to a user profile, whose ID the platform sends on each request for that end customer. For a platform offering zero data retention (ZDR), an end customer's user profile shouldn't change. When a change is unavoidable, the limit is one in any 30-day period, so this second swap has to wait.

The replacement also needs its own eligibility mark. The developer sets `efs_edc_20261119` in the new profile's `policy_attestations`, using the `platform-efs-attestation-2026-11-05` beta, and only afterward starts sending the new profile's ID on the hotel group's requests.